`CLAUDE_CODE_DISABLE_MOUSE_CLICKS` is a Claude Code environment variable (v2.1.195 or later) for fullscreen rendering. Set to `1`, it disables click, drag, and hover handling but leaves mouse-wheel scrolling working. Clicks then no longer position the cursor, expand tool output, or open links.

```bash
export CLAUDE_CODE_DISABLE_MOUSE_CLICKS=1
claude
```

If `CLAUDE_CODE_DISABLE_MOUSE`, which disables mouse tracking in fullscreen rendering, is set too, that variable takes precedence.